**Scenario: a Square shop with Gmail runs the review-reputation skill**

Suppose a shop owner has installed Anthropic's Small Business plugin and connected only Square and Gmail before using the review-reputation skill.

Square alone meets the skill's backbone requirement. That requirement asks for one connection from any of three categories: a CRM (HubSpot, Monday.com, Salesforce, Zoho CRM), a payments connector (PayPal, Square, Stripe) or a storefront (Shopify, Square). Square is listed under both payments and storefronts. An owner with no connections is not shut out either, since the skill's `sources.md` reference says it works on day one with nothing connected at all.

For disputes, Claude is told to query Square's disputes endpoint through `make_api_request` for the window, the date range under review. Square disputes are handled the same way as Stripe's. In the Stripe rule, a dispute's `evidence_details.due_by` field is a deadline, and any open one must be surfaced in the report's "do these three things" list.

Gmail is searched over that window with a seed list kept wide on purpose. It mixes complaint terms such as refund, cancel, broken, late, never again and took forever with praise terms such as thank you, lifesaver and recommend. From each match Claude takes the subject line and a sentence or two of the customer's wording for verbatim quotation. If the shop's customers wrote "took forever" and never wrote "disappointed," a narrow list could lose that theme without any warning. The skill accepts the extra matches of a wide list because theme extraction filters out the noise.